The deprecation notice in the Setup window was added for third-party (3P) deployments in Claude Desktop v1.52386.0 (2026-09-10). It appears under any managed-configuration setting that is scheduled to stop being accepted. The notice names the date on which that happens and says what to use instead of the setting.